Two people on a small team building a career-coaching site split the work: one does the server, one does the browser. They need to agree on a single request that hands the browser everything required to enter a coaching call.

The partner-built Zoom plugin in anthropics/knowledge-work-plugins gives a ready shape in Pattern 3 (REST API + Meeting SDK events) of "Retrieve Meeting Details and Subscribe to Events". The backend exposes `GET /api/meetings/:meetingId/join`, with a `role` query parameter that defaults to 0 (participant). It fetches the meeting from the Zoom API, generates the SDK signature and returns five fields:

```javascript
const { meetingId } = req.params;
const { role = 0 } = req.query;

const meeting = await getMeetingDetails(meetingId);
const signature = generateSignature(meeting.id, role);

res.json({
  meetingNumber: meeting.id,
  password: meeting.password,
  signature: signature,
  sdkKey: process.env.ZOOM_SDK_KEY,
  topic: meeting.topic
});
```

The frontend fetches this endpoint before joining.